**Q: Our research agent has only Python and a shell, no web search. What does a running clock buy there?**

It bought little in Anthropic's closest test. On September 24, 2026, Claude Opus 5.5 at `medium` effort attempted 70 research-level physics problems, an internal set adapted from the CritPt benchmark, with sandbox tools and no search. The change was a "Time matters here" sentence after the task, plus an elapsed-time stamp such as `[elapsed 252s]` before every request. A single agent took 7% less time at 4% lower cost on the typical (median) problem and scored 3.0 points lower out of 100 (95% interval 0.4 to 5.6 lower). For a team, meaning a lead that can start helper agents, typical time changed by 3% or less with no clear score change, and the lead started no helpers without the changes.